# Decision Guide: Is Zoho Books Connected for the Month-End Close?

The month-end-prep skill in Anthropic's small-business plugin has a fallback path for closing the books when the Zoho Books connector is unavailable. This guide sets out when the skill has Claude take that path and what Claude asks for once it does.

**Does any Zoho Books entry work?** The same connector can be registered twice: once as the plugin's `small-business:zoho-books` entry and once as the owner's own Zoho Books connection. The fallback is reserved for the case where no Zoho Books entry works at all.

**Is the plugin's entry unauthorized while the owner's is live?** That situation counts as connected. Claude calls the owner's entry instead and does not fall back. The rule is titled "One connector, two registrations" and is kept in the plugin's `shared/connector-neutrality.md`.

**Does nothing work?** Then Claude proceeds from files and asks the owner for three exports:

1. The Profit and Loss report.
2. The Account Transactions report, covering all accounts for the month.
3. The bank statement.

**What about the uncategorised count?** Uncategorised transactions are bank-feed lines that the owner has not yet coded, and their count is the "needs attention" signal for a Zoho Books ledger. Without the connector, the number comes from the Banking screen in Zoho Books. Claude has two acceptable courses: request the count as a fourth item alongside the exports, or state in the close packet, the write-up an accountant reads, that the count was not available.